**Q: A friend told me ap-processor will point it out if one of my regular bills changes by more than ten percent. Is she right, and why that rule?**

She is right. The ap-processor skill in Anthropic's small-business plugin tells Claude to flag a recurring bill whose amount moved more than 10% from the prior period. Recurring bills are ones from vendors such as rent, insurance or the phone company, which the skill's coding rules otherwise allow to be coded automatically. The reason given for the flag is that such a change is often the only visible sign of a rate increase the owner never agreed to.